**Will the advisor go run a search or open files to check its advice?**

*And does my executor get to see how the advisor reasoned? New to this feature of the Claude API.*

No on both counts. The advisor tool (beta, header `advisor-tool-2026-03-01`) pairs an executor, the model doing your task, with a higher-intelligence advisor model. The advisor runs without tools and without context management, under its own system prompt that Anthropic supplies. Your system prompt and tool definitions appear in the transcript that it reads, but it can't call those tools. Going the other direction, only the advice text is passed to the executor. The advisor's thinking isn't.